Retrieval Augmented Generation (RAG) can be illustrated with a financial report that has been split into chunks, such as Strategy Outlook, Balance Sheet and Risk Factors. A user asks, "What risks does this company face?" The application searches through its chunks, finds the "Risk Factors" section, and includes just that chunk in the prompt that it sends to Claude through the Claude API.